Someone who takes over responsibility for paying for Claude Models on Google Cloud (Anthropic managed) might expect to work in an Anthropic tool, since Anthropic runs the API. Billing for this product sits with Google Cloud, however. Both the subscription and the billing are managed at https://console.cloud.google.com/marketplace, which is Google Cloud Marketplace, the same place where the subscription was first purchased from the product's listing.